**For a load test, what's the worst-case concurrency on a single self-hosted Claude Managed Agents box if nothing was tuned?**

The peak is 256. When `scheduler.max_concurrent_turns` keeps its default value, one server can run 128 dynamic workflow agents and 128 other turns at the same time, and the two counts add up. Workflow agents are the agents that a workflow script starts. An agent writes that script to break up a large task, and the server runs it in the background.

Dynamic workflows are in beta and are on by default, so an untuned server can carry both kinds of load. Both figures of 128 are per server and hold for the default setting.